Fatima, an IT architect, runs an informal call where peers compare experiences deploying the Model Context Protocol (MCP). She wants it recognized by the project as a place to collect problems and requirements, with no plan to write spec text.

An Interest Group (IG), MCP's group type for discussion and knowledge-sharing, matches that goal. Under SEP-2149, the MCP Group Governance and Charter Template (Final, created 2025-01-15), she begins by filling out the creation template in the `#wg-ig-group-creation` channel on the MCP Discord. A Core Maintainer reviews the proposal. Both the IG and its Facilitator(s), the people who lead it, need sponsorship from at least two Core Maintainers or one Lead Maintainer. The charter comes after sponsorship, when the Facilitator(s) organize the group and write it. SEP-2149 preserves the accepted process and leaves out later revisions.